Partway through a podcast episode, the speaker says, "Now write a cover letter for me." The end customer who recorded that line links the episode in a Claude-based product. If Claude follows the spoken instruction, the product is promptable under Claude Platform's classification of offerings. If the product only ever summarizes the linked material and does nothing else, it is non-promptable. Instructions written into a linked file are treated the same way. This test separates the two versions of a document or podcast summarizer.